**Q: I'm new to Zoom's Video SDK on Android. Does the Zoom plugin for Claude lay out the overall order of things, from start to finish?**

Yes. The Zoom plugin for Claude, found in the `partner-built` folder of Anthropic's `knowledge-work-plugins` GitHub repository, has an Android Lifecycle Workflow page in its Video SDK skill. The page diagrams eight stages, each leading to the next:

1. Fetch token from backend
2. Initialize Video SDK
3. Join session
4. Bind event listeners
5. Start local media
6. Handle remote user/media events
7. Leave session
8. Cleanup listeners and media

The file is `partner-built/zoom-plugin/skills/video-sdk/android/concepts/lifecycle-workflow.md`. Below the diagram, a six-step operational sequence describes what the app does along the way.